Keeping Claude's general knowledge out of an answer takes an explicit instruction: the prompt should say that only the provided documents may be used. A developer building a question-answering tool over product briefs might add that rule to cut down on hallucinations, which are false or context-inconsistent statements. The advanced technique is known as external knowledge restriction. Critical information in the answers should be validated regardless.